A tool-calling loop built on the OpenAI SDK looks at why generation stopped, what text came back and which tools the model wants to call. Against the Claude API's OpenAI SDK compatibility layer, those checks work through `choices[].finish_reason`, `choices[].message.content` and `choices[].message.tool_calls`, and the position and speaker are available in `choices[].index` and `choices[].message.role`. A branch that waits for refusal text or audio output gets nothing to act on, because the layer leaves `choices[].message.refusal` and `choices[].message.audio` empty in every response.